**Signed in, but no claude.ai plugins: check how the session was launched**

A Claude Code terminal session can lack your claude.ai plugins even though you signed in with `/login`, simply because of how it was started. No sync happens and no synced plugin loads if the session runs in bare mode, if you passed `--safe-mode`, or if you gave `--setting-sources` a list without `user`. In the CLI, `user`, `project` and `local` are all on by default, so the last case arises when you narrow the list.